`/write-query`, the SQL-writing skill in Anthropic's Data Analyst plugin, tells Claude to present four things once a query is written. First comes the complete query in a SQL code block. Next is a brief explanation of what each CTE (a step defined in a WITH clause) or section does. Third are performance notes if relevant, covering expected cost, partition usage and potential bottlenecks. Last are modification suggestions for common variations, such as a different time range, different granularity or additional filters.